**Q: A menu on the site I'm automating only opens when the mouse rests on it. I don't see `mouse_move` in the action list for the claude-quickstarts browser demo, so I assume it can't trigger that. Correct?**

That assumption is mistaken. The Browser Automation Demo in Anthropic's claude-quickstarts repository has a `hover` action, and its README notes that `hover` provides similar functionality to `mouse_move` for triggering hover states. A hover state is what a page shows while the pointer rests over an element. The `hover` action moves the cursor without clicking, and the README gives tooltips and dropdowns as its uses. It is listed among the demo's mouse actions, which accept either a `ref` (an identifier for a page element) or a `coordinate`, so the menu can be targeted either way.